`auto-disabled: endpoint URL returned a redirect (3xx)` is the `disabled_reason` that a Claude Managed Agents (beta) webhook endpoint gets after answering a delivery with a `3xx`. Redirects are never followed, so the endpoint is disabled on the first attempt with no retry. When an endpoint moves, add a new one with the new URL and the same event types, then delete the old one. The replacement has its own signing secret, so update `ANTHROPIC_WEBHOOK_SIGNING_KEY`.